**Q: Prerequisites for Chat and Cowork unified? Do I need Cowork enabled first?**

Cowork isn't a prerequisite. Chat and Cowork unified, the admin setting for the new unified Claude experience on Enterprise plans, requires two capabilities to be on for the organization:

- **Chat**, because every conversation starts there.
- **Cloud code execution and file creation**, because agentic work runs remotely.

Neither Cowork nor Cowork in the cloud has to be on, and the unified experience is meant to replace both over time. One caution applies: if members still need earlier Cowork tasks that ran on their computers, keep Cowork on for their roles and the organization, since those tasks open read-only when it is off.